Privacy masking is the Zoom Cobrowse SDK feature that hides sensitive form fields from agents. An agent here is the support staff member who views a customer's browser activity live during co-browsing. The masking is based on CSS selectors, which identify the fields to cover. The zoom-cobrowse-sdk skill in the partner-built Zoom plugin, in Anthropic's knowledge-work-plugins repository, lists it among the SDK's features.